**Q: We'd like an audit record written after Claude Code uses a tool. If I set that up centrally, what happens to hooks our developers wrote themselves?**

Claude for Government has two separate Config settings for this, in the Claude Code category (visible during early access once your agency has access). **Managed hooks**, default None, are hooks that run in every member's Claude Code sessions, and a command that writes an audit record after a tool use is one example.

**Member-added hooks** decides whether hooks and custom status lines from members' own settings or their projects' settings run as well. Its default is **Blocked**, so your developers' hooks don't run unless you change it. Managed hooks still run, and in Claude Desktop so do hooks inside plugins.